**Troubleshooting Git failures on a self-hosted Claude Managed Agents server**

**A `400` says that the URL must be on `github.com`.** The repository's host isn't listed in `git.allowed_hostnames`, the setting that names the Git hosts a session can use. The message mentions `github.com` even when you list other hosts, so it doesn't mean that GitHub is required. Add the exact hostname to the list.

**Git requests get a `403` partway through a session.** The session may have reached `git.max_session_transfer_bytes`, the Git traffic that one server carries for one session, with uploads and downloads added together. The default is `8589934592` bytes (8 GiB), and at the limit the server refuses the session's next Git requests. The count returns to zero each time a sandbox picks up the session. You can raise the value, or set `0` for no limit. Any other value must be at least `1048576`.

**A renamed repository stopped working.** The server refuses redirects, including the one for a renamed repository. Use the current URL.

**SSH, Git LFS or a GitLab subgroup fails.** The server supports neither SSH nor Git LFS. A repository URL has one owner and one repository name, which rules out a repository in a GitLab subgroup.

**The Git host rejects the token.** The host has to accept the token as the HTTP Basic authentication password, with `x-access-token` as the username.

**A push is refused.** Agents can't push at all until `git.allowed_push_refs` is set. Check that the branch is covered: `refs/heads/agent/` allows every branch under it, while `refs/heads/agent` allows only that branch. Tag pushes and branch deletions are always refused, as is any change to something that isn't a branch.